At a small fabrication plant, nobody has connected any business systems to Claude. A quality technician has an inspector's notes and a few exported files, and he wonders whether he can still take a defect through the full corrective-action workflow and what he should type to begin.

He can. The `inspection-to-capa` skill in the Claude for Manufacturing plugin requires no connector. Where Microsoft 365 and the ERP (Oracle NetSuite or Infor M3) are connected, it reads them. Otherwise it runs on pasted findings and file exports.

The skill is meant to be used when someone asks for the full corrective-action workflow or says one of these phrases:

- "run the CAPA chain"
- "take this nonconformance through to an 8D"
- "inspection to CAPA"

The technician can say any of them and paste in the inspector's notes.